**I just took over as admin for our Claude Enterprise org. Is there a single place to see whether our security settings match what Anthropic recommends?**

Yes, the security center does this. Anthropic announced it in beta on November 5, 2026, as a page in Organization settings. It covers the security settings for chat, Cowork, and Claude Code together and measures them against Anthropic's recommended configuration, so you don't have to review them one at a time. Each control lists its current value, the recommended value where one exists, and a link to the setting where you can change it. The page also points out which settings are new or were recently changed.